Running storage buckets is the last thing a three-person platform team at a board-game publisher wants to do. They have been asked to stop Anthropic's staff from reviewing safety findings for their rules-explainer bot, and they assume this means hosting the data themselves.

It doesn't on Claude Platform. Enterprise Data Controls, which is in beta there, lets an organization turn off Anthropic Human Review while staying on Anthropic-managed storage. Anthropic Human Review is the step in which a small Anthropic team can review what automated safety monitoring finds.

The other option, Enterprise Frontier Safeguards (EFS), serves a different goal: the organization brings its own storage and does its own review. The publisher wants neither of those jobs, so Enterprise Data Controls fits. A company that did want its own bucket and its own reviewers would choose EFS.